**Comparison: Zoom endpoints with and without an unsuffixed scope**

The granular scopes reference in the partner-built Zoom plugin (repository anthropics/knowledge-work-plugins) lists the OAuth scopes for each Zoom Meeting API endpoint. Some endpoints are listed with an unsuffixed scope as well as `:admin` and `:master` versions, while others are listed only with the two suffixed versions.

*Only `:admin` and `:master`.* According to the reference, each stem below appears only with one of the two suffixes attached.

| Group | Endpoint | Scope stem |
|---|---|---|
| SIP Phone | Enable SIP phone | `sip_phone:write:sip_phone` |
| SIP Phone | Update SIP phone | `sip_phone:update:sip_phone` |
| SIP Phone | List SIP phones | `sip_phone:read:list_sip_phones` |
| SIP Phone | Delete SIP phone | `sip_phone:delete:sip_phone` |
| Tracking Field | Get a tracking field | `tracking_field:read:tracking_field` |
| Tracking Field | List tracking fields | `tracking_field:read:list_tracking_fields` |
| Tracking Field | Create a tracking field | `tracking_field:write:tracking_field` |
| Tracking Field | Update a tracking field | `tracking_field:update:tracking_field` |
| Tracking Field | Delete a tracking field | `tracking_field:delete:tracking_field` |
| TSP | Get account's TSP information | `tsp:read:tsp` |
| TSP | Update an account's TSP information | `tsp:update:tsp` |
| Summaries | List an account's meeting or webinar summaries | `meeting:read:list_summaries` |

Enabling a SIP phone is therefore listed as `sip_phone:write:sip_phone:admin` or `sip_phone:write:sip_phone:master`, and no bare `sip_phone:write:sip_phone` appears in the table.

*All three forms.* Meeting surveys fall on the other side. Getting a meeting survey uses `meeting:read:survey`, updating one uses `meeting:update:survey`, and deleting one uses `meeting:delete:survey`. The reference lists each of these three in unsuffixed form and again with `:admin` and with `:master`, for example `meeting:update:survey:admin` and `meeting:update:survey:master`.